**Four ways to disconnect, sorted by how much they end**

An agency runs three Claude-powered apps for funeral homes, one of them a test app, and wants a cheat sheet so staff end exactly what they intend. The homes pay through Linked billing, part of Claude Platform OAuth (beta).

From the back end, in a revocation request to `auth.claude.com`:

* `connection_id` ends that single connection. Use it when you have it.
* `user_profile_id`, sent in its place, ends every connection of that app on the profile, even one made after you stored your IDs.

In the Claude Console:

* **Unlink** under **Linked customers** on an app's **Overview** tab affects that app only.
* **Unlink** on the User profiles page ends the profile's connections to all your apps, test apps included.

Whichever route is chosen, new requests that bill the customer stop until you exchange the code of a new approval.